**Consistency over luck: why one founder chose LeBron James and Warren Buffett**

Staying consistent for a very long time, rather than relying on luck, is the path to greatness that one founder said he admires, and consistency links the two people he picked as inspirations. In LeBron James he saw it alongside discipline and a long-term mindset. In Warren Buffett, from what he called a "very different field," he saw it alongside patience and clarity of thinking over decades. These picks came from Respiro creator Kostiantyn Vlasenko, answering "Who or what inspires you?" in Anthropic's Claude Code Day Zero Questionnaire, published May 1, 2026. Respiro is a stress management app for iOS.